An IT lead assumed that keeping project conversations in the most hands-on mode meant no work would begin unprompted. Then one finished job set a second job going overnight.

In Claude Desktop on third-party (3P), the app starts an automatic turn in a project chat when a thread (a task of the project) ends or a thread's reminder comes due. From version 20.12914.0, Claude starts threads in that turn without asking in **Manual** and **Accept edits** mode, unless `autoModeEnabled` is `false`, and it steers existing threads without asking in those modes. From 20.24353.0, Claude steers threads without asking even if `autoModeEnabled` is `false`, from the project chat or from another thread. What one thread reports can therefore set another to work with nobody asked. Setting the key to `false` doesn't stop that steering. Each thread still asks as its own mode says.